**Q: What does the Claude Code Security Reviewer Action check before I customize anything?**

The default scan in `anthropics/claude-code-security-review` already includes five categories:

- Input Validation (SQL injection, command injection, XXE, etc.)
- Authentication & Authorization
- Crypto & Secrets Management
- Injection & Code Execution
- Data Exposure

You can add categories of your own through the action's `custom-security-scan-instructions` input, which points to a text file. Those custom categories should complement the five defaults and not duplicate them. SQL injection, for instance, is already part of Input Validation, so a custom category that lists it again would be redundant.